**New to this: if I ask Claude Code's `/claude-api` skill to add OpenTelemetry to my project, what does it offer, and does it know which credentials can manage destinations?**

Claude Code 2.1.309 (October 22, 2026) updated the `/claude-api` skill on both points. When asked to add OpenTelemetry, the skill was improved to offer API tracing alongside SDK tracing, so you are shown both. On credentials, the update reflected that service account keys and Workload Identity Federation tokens could now manage OpenTelemetry destinations. If you authenticate with either of those credential types, the 2.1.309 version of the skill accounts for that ability.